**Uniqueness of a tunnel's `domain`**

The `domain` that the `anthropic_beta_tunnels` data source reports for a tunnel is globally unique and never reused. That holds even after the tunnel is archived, so an archived tunnel's hostname is not given to another tunnel. `domain` is the Anthropic-assigned hostname under which MCP server URLs are routed through the tunnel, and the data source belongs to the Anthropic Terraform provider, which is in public beta.